**Q: We run a recurring Zoom meeting and I want the recording of one particular session. Which identifier should I be sending, and when do I use the other one?**

Send the UUID, the identifier that Zoom generates for each specific meeting instance. The numeric Meeting ID is reusable across a recurring meeting, whereas the UUID points at a single occurrence. The Zoom Plugin's API Architecture reference divides the Zoom REST API use cases this way:

| Use case | Identifier |
|---|---|
| Get a scheduled meeting | Meeting ID |
| Get a past meeting instance | UUID |
| Get recordings for a specific session | UUID |
| Report on a specific occurrence | UUID |

Of these four tasks, fetching a scheduled meeting is the only one that takes the Meeting ID.